**Which Managed Agents lists let me page backward?**

*My "previous" button works for sessions, but when I list agents the field it reads isn't in the JSON at all. Bug?*

That is expected. In Claude Managed Agents (beta), backward pagination is currently supported only on `GET /v1/sessions`. Its response includes `prev_page`, a cursor for the previous page that you pass back in the `page` query parameter. On the first page of sessions, `prev_page` is `null`. Endpoints without backward pagination, such as the agents list, omit `prev_page` entirely: the field is absent, not `null`. If one parser handles several list endpoints, treat the cases separately. A `null` means you are on the first sessions page, and a missing field means the endpoint can't go backward.